**No diagnostics in a Claude Code cloud session**

If Claude gets no language server diagnostics and no code navigation while you work in a Claude Code cloud session, that is the expected behavior. Plugin language servers are not started in cloud sessions. To have Claude see type errors after its edits and look up definitions by symbol, use a terminal session, which is where code intelligence plugins such as `typescript-lsp` or `pyright-lsp` work.